**Four mistaken assumptions about the claude-api skill's latency workflow**

The `latency-optimize` workflow in the claude-api skill guides an agent in reducing the time per completed task in a Claude API application. Each assumption below is wrong, and the correction follows it.

**"Any timing requires the full application."** A single request shape can be timed with the application switched off. The skill ships a probe script for that purpose at `shared/latency-optimization/latency_probe.py`.

**"A speed-up technique needs no vetting."** Every lever, meaning a type of change that can shorten the wait, has its own heading in `shared/latency-optimization/levers.md`. The entry states its risks alongside its definition, the situations it suits and the docs page to fetch. Caching, streaming and limits get no exemption: no change is treated as safe for answer quality until the project's eval, its test of that quality, says so.

**"Each decision needs a separate prompt and a catch-all choice."** The `AskUserQuestion` tool accepts several decisions in one call, each written as a question with two to four concrete options and the recommended one placed first. A hand-written "Other" entry only duplicates the free-text option that the tool adds automatically. When the tool is absent, as in headless runs, the agent falls back to one short question at a time.

**"Everything must be finished inside this one workflow."** Work can be passed on. The workflows that `latency-optimize` hands over to are `hillclimb`, `build-eval`, `preserved-thinking-migration` and `prompt-audit`. Agreeing to such a handover starts the other workflow and nothing more, so its billed runs and sign-offs are still approved separately.